A developer of a tenant-notice generator for property managers wants control over which revision of each piece of packaged expertise the agent uses. He assumes he can choose a revision only for the package his company wrote, and not for the PDF one from Anthropic.

In Claude Managed Agents these packages are skills, listed in the agent's `skills` array. Every skill reference accepts a `version` field, whether its `type` is `"anthropic"` (pre-built) or `"custom"` (created through the Skills API). The value is `"latest"` or a specific version number, so either kind can be pinned. The field is optional on both kinds and defaults to `"latest"`.

In this Python `skills` argument to `client.beta.agents.create()`, both entries use the latest version, the first explicitly and the second by default:

```python
skills=[
    {"type": "anthropic", "skill_id": "pdf", "version": "latest"},
    {"type": "custom", "skill_id": "skill_abc123"},
]
```